**What does the `managed` label next to a connector in Claude Code mean? Does it get different treatment?**

The label tells you who handles the connector's authentication. A connector is an MCP server added in claude.ai, and Claude Code marks one as `managed` when your organization manages its authentication in claude.ai. You'll see the marker in two places: the `/mcp` panel and the `/plugin` manager.

Beyond that, the treatment is the same. Managed status doesn't alter how Claude Code connects to the connector, and it doesn't alter how Claude Code applies your organization's tool controls to it.